Mode 3 of the closing-checklist skill, part of the corporate-legal plugin in Anthropic's claude-for-legal repository, handles status updates. The update comes from the user or from the dataroom-watcher agent. The skill tells Claude to find the matching item on the deal's closing checklist and then change its status and the last-updated date. A user invokes it with `/corporate-legal:closing-checklist`, followed by an item ID and the new status:

```
/corporate-legal:closing-checklist
CP-002: Acme responded, consent form attached, needs countersignature
```